**Usage figures on a plugin's or skill's page**

**Users (30d)** and **Activity (30d)** are the usage figures on an item's page opened from the **Inventory** tab in Claude's **Organization settings**. The first counts distinct people who used the plugin or skill in the last 30 days, and the second counts the times it was used. These numbers aren't limited to Owners. Members on Team and Enterprise plans see the same figures when they open the plugin's or skill's own page themselves.